Appending any query parameter to a Security posture request makes the Compliance API reject it, as does omitting `anthropic-version`, sending an invalid one, or calling while the Compliance API is not enabled for the parent organization; these produce 400 `invalid_request_error`. A recognized key that may not call the endpoint, usually for want of both `read:compliance_org_data` and `read:org_audit`, produces 403 `permission_error`. An absent or unrecognized `x-api-key`, or one that is not a Compliance Access Key or Admin API key, produces 401 `authentication_error`. The error body matches the rest of the Compliance API.